An operations director is preparing a slide for his leadership team. He wants to show what happened when another company automated its safety inspections with AI, and he needs figures on quality, speed and cost rather than general impressions.

Anthropic's case study of AES, a global energy company, gives three headline numbers for its use of Claude via Google Cloud in safety audits. Audit accuracy increased by 10-20%. Audit results were generated 96% faster. Audit costs fell by 99%. The director should present the accuracy gain as a range, since that is how it is reported, and label all three as results reported in Anthropic's case study for AES's own internal audits. Together they cover the three things his team will ask about: whether the reports got better, whether they arrived sooner, and whether they cost less.